# Code Review: A Web Fetch Tool Definition Under Legacy ZDR

An organization already operating under Legacy ZDR (a Zero Data Retention arrangement) submitted this tool definition for a Claude Messages API call made with the Python SDK:

```python
tools = [{"type": "web_fetch_20260318", "name": "web_fetch"}]
```

**Comment 1: eligibility is lost by default.** The web fetch tool is ZDR eligible, with restrictions applying to Covered Models. Versions from `web_fetch_20260209` onward, including this one, are not eligible for Legacy ZDR or EFS ZDR by default, and the reason is dynamic filtering. Filtering is turned off by adding `allowed_callers`:

```python
tools = [
    {
        "type": "web_fetch_20260318",
        "name": "web_fetch",
        "allowed_callers": ["direct"],
    }
]
```

**Comment 2: understand what the change gives up.** Dynamic filtering lets Claude write and run code that discards irrelevant parts of fetched content before they enter the context window. It cuts token use while holding response quality, and it is offered on Claude 4.6 and later models and Claude Mythos Preview. With `"allowed_callers": ["direct"]`, that token reduction is no longer in effect.

**Comment 3: publishers follow their own policies.** ZDR eligibility does not govern the websites that are fetched. A publisher might retain request data, such as the fetched URL and request metadata, under its own policy. The pull request description should not claim that a fetch leaves no record anywhere.

**Comment 4: portability.** This definition works on the Claude API. If the same service is later deployed on Microsoft Foundry hosted on Azure, the type must become `web_fetch_20250910`, the only version supported there. That basic version lacks dynamic filtering, response inclusion and cache bypass. Foundry deployments hosted on Anthropic accept all versions.